# Troubleshooting: the Claude Code footer says `dictation stopped`

**Symptom.** You were dictating in the Claude Code CLI with tap mode (the voice dictation mode where one tap of `Space` starts recording and another sends the prompt), and recording ended before your second tap.

**State of your words.** They remain in the prompt and have not been sent. Press `Enter` to send them. The footer explains the stop, and the part of its message that begins with `dictation stopped` names the cause.

| Footer text | Cause |
| :- | :- |
| `dictation stopped after 1m with no new words` | Sixty seconds passed without a recognized word. |
| `dictation stopped at its 10m limit` | The recording ran for 10 minutes. |
| `dictation stopped: lost the connection` | The link to the transcription service closed, or it failed and couldn't be reopened. |
| `dictation stopped: lost the microphone` | The program that records your microphone, such as SoX or `arecord`, exited or couldn't start. |
| `dictation stopped: the prompt lost focus` | A panel such as the model picker opened, or you opened the transcript viewer. |
| `dictation stopped: the terminal detached` | The last terminal still attached to a background session detached. |
| `dictation stopped: the prompt changed` | The text in the prompt changed, for instance because you typed in it. |

**Messages that call for a specific step.** If the `1m` message appeared although you were talking, try the fixes for the `No speech detected` error. After `the prompt changed`, send the prompt or clear it before you dictate again.